A QA lead, Olumide, adds one status line to the Claude Code conversation for every test case in a suite of 800. The lines stop appearing partway through the run.

His add-on is a mod, a plugin with event hooks, and each line is a row from `$.ui.place`. One mod can have at most 500 such rows in a conversation at one time. At the limit, a call with a new `id` resolves to this value:

```js
{ isPlaced: false, reason: 'a plugin holds at most 500 placed rows' }
```

The call resolves instead of rejecting, so code that only watches for errors misses the refusal. Olumide should check `isPlaced` on the result, and place one row per test group so that the total stays within 500.